`bypassPermissions` works only for a non-root user, according to the CLAUDE.md of the archived riv2025-long-horizon-coding-agent-demo, an autonomous coding agent built on the Claude Agent SDK and Bedrock AgentCore. The Claude CLI refuses the flag `--dangerously-skip-permissions` when it is running as root. To meet that condition, the demo's Dockerfile creates a non-root user called `agent` with UID 1000.